# Worked example: an MCP tool that accepts either an ID or a name

Suppose a Model Context Protocol (MCP) server offers a lookup tool, and callers sometimes know a resource's ID and sometimes only its name. Schema composition, which means combining subschemas with keywords such as `oneOf`, expresses this choice. MCP proposal SEP-2106 (created 2026-01-06, Final) allows such keywords in `inputSchema`, the schema for a tool's arguments, and demonstrates them with `find_resource`:

```json
{
  "name": "find_resource",
  "description": "Find a resource by ID or name",
  "inputSchema": {
    "type": "object",
    "oneOf": [
      {
        "properties": { "id": { "type": "string", "format": "uuid" } },
        "required": ["id"]
      },
      {
        "properties": { "name": { "type": "string", "minLength": 1 } },
        "required": ["name"]
      }
    ]
  }
}
```

The top level keeps `"type": "object"`, because tool arguments are always objects. The first branch requires `id`, a string in `uuid` format. The second requires `name`, a string with a `minLength` of 1. Clients written before the proposal may fail to validate an `inputSchema` that has keywords beyond `type`, `properties` and `required`.

Nothing in this schema is particular to MCP, which reflects a goal of SEP-2106: off-the-shelf JSON Schema validation libraries should work without MCP-specific customization, so existing knowledge and tooling carry over. It also puts MCP in step with OpenAPI 3.1, which uses JSON Schema 2020-12.

OpenAPI served as the precedent. Version 3.0 relied on an "extended subset" of JSON Schema with custom restrictions, for example requiring `nullable: true` where standard JSON Schema would allow `"null"` as a type. Version 3.1 accepted breaking changes in order to align fully with JSON Schema 2020-12, and the outcome was better tooling compatibility and less ecosystem confusion.